**Can I compact a long Claude conversation without losing the exact wording of the last few exchanges?**

*My chat app summarizes history when it gets long, but users keep referring to something Claude said a minute ago, and a summary blurs it.*

Yes. The pattern you want on Claude Platform is keep-tail compaction, currently in beta on the Messages API (header `compact-2026-09-04`). It builds on on-demand compaction, where you ask the API to summarize messages and get a summary block back. With keep-tail compaction, only the older turns are summarized, and the most recent turns follow the summary word for word. Use it whenever the latest few turns have to reach Claude verbatim, as in your case, while the earlier part of the conversation can safely shrink to a summary.